**Asking an admin for a higher usage limit from Claude Code**

A member who needs a higher usage limit can ask their admin for one from inside Claude Code. With release 2.1.248, that route opened to people on Enterprise trials, people on self-serve Enterprise, and people in Enterprise organizations whose billing runs through AWS Marketplace. The slash command for making the request is `/usage-credits`.